Every week, a veterinary-supply shop's reorder agent checks stock, prices and delivery windows through many tool calls. Its developer measures that about half the input is reused at the lower rate and wonders whether that is normal. The reuse is prompt caching, and Anthropic's production figures give a yardstick. They cover first-party Claude API traffic for the 14 days ending August 23, 2026, direct API product only, with Anthropic-internal organizations excluded. Among agent loops, the median organization-day (one organization's usage on one day) read 84.2% of its input tokens from the prompt cache, and the upper quartile read 91.7%. About 72% of coding organization-days read 80% or more. The developer can divide cache-read tokens by all input tokens, using each response's `usage` fields, and compare. A share near half sits well below that median.